When a business owner tells Claude "we rebranded" or "I want Word docs instead," the request concerns how deliverables look or what format they come in. Phrases such as "change my colors," "update my brand," "make the reports match our new look" and "change how you give me reports" fall in the same group. In Anthropic's Small Business plugin, these requests, and any others about the look or format of the plugin's output, are the intended triggers for the brand-style skill.